Astronomer Data Agents, a Claude plugin for Apache Airflow and Astronomer, equips Claude with 22+ specialized skills, according to its marketplace listing. The listing says these skills span the full data pipeline lifecycle. It names five areas: authoring DAGs (Airflow's pipeline definitions) with best practices, debugging pipeline failures, tracing data lineage, profiling warehouse tables, and managing both local and cloud deployments.